**Sorting Claude features into beta and non-beta for a Java code review**

Q: Our reviewer says anything newer than plain messages in the Claude API Java SDK has to go through the beta client. Is that right?

A: No. Most features run on the regular `client.messages()` path: user profiles, Agent Skills, cache diagnostics, generated files, the memory tool, programmatic tool calling, strict tool use, tool search and web search. Three features need `client.beta().messages()`: context editing, the MCP connector and task budgets. The choice affects your imports as well. Non-beta calls take types from `com.anthropic.models.messages`, and beta calls take them from `com.anthropic.models.beta.messages`. Each package has its own `MessageCreateParams`, so import the one that matches the client path you call.